# Reference comparison: rerunning MCP tunnel setup on Helm, Argo CD and Docker Compose

Each deployment tool for a Claude Enterprise MCP tunnel has its own way to run the setup component again. The entries below use the default install name `mcp-tunnel` and cover research preview tunnels only on release 3.0.0 or later.

| Tool and situation | What to do |
|---|---|
| Helm, `helm history mcp-tunnel -n mcp-tunnel` lists only a failed revision 1 | Run `helm uninstall mcp-tunnel -n mcp-tunnel`, which keeps the `mcp-tunnel` Secret, then install the chart again |
| Helm, failed upgrade | Keep the release and repeat the same `helm upgrade` |
| Helm, anything else | Keep the release and apply the change |
| Argo CD | Set `setup.skip: false` and start a full sync |
| Docker Compose | Run the setup component from the deployment directory on the first host |

## What changes with your own CA

An install that uses your own certificate authority (CA) gets a different adjustment from each tool:

- **Helm:** When applying the change in the "anything else" case, place `--set setup.force=true` after `-f values.yaml` to make setup run.
- **Argo CD:** Return `setup.skip` to `true` after the sync.
- **Docker Compose:** Setup needs no token, so the whole command is `docker compose run --rm -T setup`.

On Docker Compose, setup writes its CA and the proxy's server certificate into `data/`. A CA that is already in that directory is kept.

## The shared last step

All three tools end the same way. Once setup passes, complete whichever install or procedure it interrupted. When it interrupted none, check whether to switch to a CA that setup added.